**Q: That piece on the Anthropic salesperson who built tools with Claude Code: part of a series?**

Yes. The article, titled "How one Anthropic seller rebuilt his team's workflows with Claude Code" and dated June 5, 2026, belongs to Anthropic's "How Anthropic uses Claude" series. It profiles Jared Sires, a former account executive who used Claude Code to build tools for his sales team and shipped them as a plugin in Claude Cowork. Its closing lines name the series and tell readers to stay tuned for more "How Anthropic uses Claude" stories.